After three years with an outside agency, a regional gym chain is moving its paid ads to a newly hired internal marketer. The marketing director worries about what gets lost in the move: who has access, who owns what, how work gets checked, and why past choices were made.

`ppc-agency-handoff` is built for a transfer like this one. The skill belongs to PPC & Paid Media Skills - Automations.app, a plugin that Automations.app offers in the Claude marketplace. It prepares a PPC handoff for either an agency or an in-house team, and it covers four things: permission, ownership, quality controls and decision history. Those four line up with the director's worries, from access through to the record of earlier choices. With the plugin added to Claude, she can use the skill to prepare the handoff for the new hire.